**Q: When should I stop troubleshooting an Entra email mismatch myself and go to Claude Support? What will they need?**

For Claude Enterprise plans and Console organizations using SCIM provisioning with Microsoft Entra ID, contact Support when:

- the SCIM and single sign-on (SSO) attributes appear identical but people still can't access their seats;
- you need confirmation of the email Claude recorded during SCIM provisioning for specific people;
- ghost accounts (wrong-email seats) or rogue free orgs need cleaning up;
- people hit an out-of-seats error despite available contracted seats.

Include your organization's domain, the affected person's email, and screenshots of the attribute mappings.